viaNexus, the financial data marketplace listed in the Claude marketplace as viaNexus vAST, says that its data is sourced directly from over 30 institutional data partners, which it describes as premier. It names six of them as examples: EIU, MT Newswires, Aiera, BMLL, ExtractAlpha and IndexOne. The partner count is viaNexus's own figure.